**Dividing the work between your authorization server and MCP server**

A team that runs both servers may wonder where the new code goes when adding support for Claude Managed Agents. Checking an incoming JWT's issuer, signature, type and `jti` happens at the authorization server's token endpoint. The MCP server keeps doing what it already does: it validates the resulting access token like every other token it receives. The JWT that the authorization server exchanges for that token is the workload authorization grant, currently in beta.